**Q: I've got a file Claude generated and its metadata from the Compliance API. How do I trace it back to the message it came from?**

Start with `claude_chat_id` in the file's metadata, which is the chat the generated file belongs to. When that field is set, the Claude Compliance API lets you fetch the chat's messages from this path:

```
/v1/compliance/apps/chats/{claude_chat_id}/messages
```

Go through the messages and match your file's ID against `generated_files[].id`. A match identifies the message that produced the file. This lookup depends on `claude_chat_id` having a value. The field is null when no chat is recorded for the file, and in that case you have no chat ID to put in the path.